Refused output, in the Resumable Messages beta of the Claude API (header `resumption-2026-10-08`), is what a model wrote in a turn before it refused. When another model takes over that turn, it doesn't see all of this text. A passage reaches it only when a tool result comes after the passage. Any other text is hidden from it, and it starts that text again after the `fallback` block, the content block that marks the change of model.